# Worked example: one entry through the scan-plugins pin check

Suppose an external marketplace entry is scanned by the scan-plugins GitHub Action (anthropics/claude-plugins-community). It declares three MCP servers and ships one skill. The static pin check looks for servers whose `command` is a package-manager runner (`npx`, `bunx`, `uvx` or `pipx`) with a floating spec.

| Item | How it runs | Result |
|---|---|---|
| Server A | `npx`, package tagged `@latest` | Floating: a dist-tag |
| Server B | `uvx`, a version range | Floating: a range |
| Server C | `bunx`, bare unversioned name, not locally vendored | Floating: a bare name |
| Skill | `npx` invocation in markdown under `skills/` | Out of scope |

Servers A, B and C launch registry-resolved code at session start, and the entry's pinned source SHA does not fix that code. Server C would count as floating even if its name sat under a symlinked `node_modules`. The skill is ignored on purpose, as invocations in `commands/` or `agents/` markdown would be: those run agent-invoked and permission-gated, a different trust shape from a session-start auto-launch.

Detection is always on, so the run produces three `::warning` annotations, one per floating server. The summary shows an `Unpinned auto-exec` column, and the `scanned` and `pin-scanned` outputs carry `unpinned_autoexec_runtime` and `unpinned_autoexec_specs` fields. With default settings the check only annotates. With `fail-on-unpinned-autoexec: true`, any non-waived floating launcher fails the job.

Now suppose the repository passes a repo-local waiver file through `launch-shape-waivers`, and its package-grained waivers cover only A and B. The finding stands, because every floating spec of an entry must match an adjudicated prefix. The line format for that file is given in `action.yml`.